**Q: I'd assumed anything Anthropic publishes for calling Claude is a full Messages API client. Is that true of the Apple and OpenAI options?**

It isn't true of either. Both belong to Anthropic's libraries and integrations, which expose Claude through another framework's API surface instead of the Messages API directly. The Apple Foundation Models library is a Swift package that makes Claude available through Apple's `LanguageModelSession` API. OpenAI SDK compatibility lets you use Claude through the OpenAI SDK surface. Neither is a general-purpose Messages API client. When that is what you need, use one of Anthropic's client SDKs, which exist for Python, TypeScript, C#, Go, Java, PHP, Ruby, and Rust (in beta).